`limit` and `has_more` answer different questions on `GET /v1/organizations/rbac_groups/{rbac_group_id}/members`, the Claude Enterprise Admin API listing of a group's members. A page can hold fewer entries than `limit` without being the last one, because the listing omits anyone who is not a current member of the enterprise's organizations. `has_more` is the field that says whether further results exist, and it can be `true` on such a short page.